Drawing out a research project's assumptions means probing it from six angles: the biology that has to be true, the capabilities the technology needs, the premises embedded in the experimental design, the ability of the analysis to deliver, the possibility of validating the findings if all goes well, and whether those findings will be interpretable and meaningful. Claude is told to ask the user about each of these in Phase 2 of the Risk Assessment and Assumption Analysis skill, part of Anthropic's Bio-Research plugin.